**Shrinking a long conversation in Claude Code**

To reduce the tokens a Claude Code conversation occupies, a user can swap the full history for a structured summary while most content loaded at startup comes back on its own. One illustrative session dropped from 22,225 tokens to 10,195 this way, keeping the startup material, one invoked skill body and a summary of 1,725 tokens. Results depend on file lengths, connected MCP servers and the size of CLAUDE.md, so those counts are only examples. The command that does this is `/compact`.